The `delete` method of `client.files` takes a file ID and deletes that file from the Claude Files API. In the Anthropic Python SDK, the ID can be a literal string or the `id` of the object that an upload returned. Deleting is a free operation, like uploading and listing. The method is used without a beta header on SDK 0.124.0 or later.

```python
import anthropic
from pathlib import Path

client = anthropic.Anthropic()

uploaded = client.files.upload(file=Path("report.pdf"))
# ... use uploaded.id in messages ...
client.files.delete(uploaded.id)
```